A small script at an e-signature add-on company files every confirmation email into a contracts folder. Its author assumes that the next agreement accepted in the Claude Console will land there too. One of the company's workspaces encrypts with a key that the company manages in AWS KMS.

The agreement is Anthropic's Business Associate Agreement (BAA), accepted when enabling HIPAA readiness on Claude Platform on AWS, a step that is permanent. On acceptance, Anthropic emails a record to the address entered during account setup, so that is the inbox the script would have to watch.

The encryption key adds an exception. If any workspace has a customer-managed encryption key (CMEK), Anthropic might not email the record. This company shouldn't depend on the message arriving. After accepting, the administrator downloads the BAA from the **HIPAA compliance** card in the Claude Console and files it by hand.